# Troubleshooting: an Archive Agent call on Google Cloud (Anthropic managed)

**Situation.** You want to archive a Managed Agents agent on Google Cloud (Anthropic managed), and the request you adapted from another platform is not working. Archive Agent is a beta operation of the Claude API whose basic form is `POST /v1/agents/{agent_id}/archive`. Compare your call with this reference command:

```bash
curl https://claude.googleapis.com/v1/projects/$ANTHROPIC_GOOGLE_CLOUD_PROJECT/locations/global/workspaces/$ANTHROPIC_GOOGLE_CLOUD_WORKSPACE_ID/invoke/v1/agents/$AGENT_ID/archive \
    -X POST \
    -H 'Content-Length: 0' \
    -H 'anthropic-version: 2026-10-21' \
    -H 'anthropic-beta: managed-agents-2026-04-01' \
    -H "Authorization: Bearer $(gcloud auth application-default print-access-token)"
```

**Check the host and the path prefix.** The host is `claude.googleapis.com`. The usual `/v1/agents/$AGENT_ID/archive` path comes last, after a prefix that names your project, the `global` location and your workspace, followed by `/invoke`.

**Check where the workspace ID is.** This variant carries the project and the workspace ID as URL segments. An unset `ANTHROPIC_GOOGLE_CLOUD_PROJECT` or `ANTHROPIC_GOOGLE_CLOUD_WORKSPACE_ID` variable leaves a gap in the address.

**Check the token.** The bearer value is the output of `gcloud auth application-default print-access-token`, not `$ANTHROPIC_API_KEY`. Keep that header in double quotes so the shell runs the command substitution.

**Check the method and length.** The call is a POST, and the reference command declares its empty body with `Content-Length: 0`.

**Check the version and beta headers.** Anthropic's examples for this endpoint send `anthropic-beta: managed-agents-2026-04-01` alongside `anthropic-version: 2026-10-21`. The two dates differ, so make sure they were not swapped or copied into each other.